A new file has turned up under `review-cases/` in an Enterprise Frontier Safeguards (EFS) bucket for Claude traffic on Amazon Bedrock, and a clock of 7 calendar days started when it arrived. The file lists transcripts in which automated review found possible misuse. The bucket's holder should read them, look into what happened, and write a response named after the Case's ID at `review-responses/CASE_ID.json`. EFS calls this a Safety Case.